`client.organization.academy.enrollments.list` lists an organization's Academy enrollments in the Anthropic Python SDK. It needs no ID in its path and accepts only keyword parameters (`**params`). The request it sends is GET /v1/organizations/academy/enrollments. Its return type is `SyncPageCursor[AcademyEnrollment]`, a page type whose items are `AcademyEnrollment` objects. The variable `client` in the example is the SDK client.

```python
enrollments = client.organization.academy.enrollments.list()
# returns SyncPageCursor[AcademyEnrollment]
```